A Claude customer support chatbot can be told how to represent a brand. The developer instructs Claude on the company's tone and values, and Claude can then represent them consistently across conversations. Human agents, by comparison, might differ from one another in communication style. Anthropic's guide to customer support agents on Claude Platform counts this as one of five indicators for automating portions of support with an LLM.